After importing memory from another AI provider, you might find that Claude did not keep some personal details that have nothing to do with your work. One reason is the design of Claude's memory, which concentrates on work-related topics so that Claude collaborates more effectively. Imports are also experimental and may not always be incorporated successfully. Specific information can still be added to memory yourself, starting from **Settings > Your Claude** and "Manage" next to **Your memory**.